# Worked example: standing instructions plus a one-time request for PR Steward

Priya opens several GitHub pull requests a week in repositories where PR Steward is on. PR Steward is an agent that pushes fixes for review feedback, failing checks, and merge conflicts. She wants its help with checks, prefers to talk to reviewers herself, and wants the base branch merged in only when it's needed to clear a conflict.

**Step 1: the toggles.** She opens **PR Steward** in **Settings > Code** on claude.ai and selects **Customize** for **How much should Steward do on its own?**. All toggles are on at first: **Failing CI and merge conflicts**, **Findings from Code Review and other review bots**, **Reviewer comments**, **Reply and resolve threads** (which needs **Reviewer comments** on), and **Include your draft PRs**. She turns off **Reply and resolve threads**. A repository's `.claude/skills/steward/SKILL.md` can still say something else.

**Step 2: the base branch.** Because **Failing CI and merge conflicts** stays on, she can set **Update your branch from the base**. Of **When it falls behind**, **Only on conflicts**, and **Never**, she picks **Only on conflicts**.

**Step 3: saved instructions.** She clicks **Edit** beside **Instructions for Steward**, a button that is hidden while **Off** is selected. The field takes up to 1,000 characters. She enters the following and clicks **Save changes**:

```text
Keep commits small.
Don't reply to reviewers for me.
```

These lines apply to every pull request that she opens.

**Step 4: one pull request.** Later, lint and tests both fail on a pull request she opened, and she is still rewriting the tests. A setting would be too broad, so she starts a comment on that pull request with `@claude`:

```text
@claude only fix the lint failures. I'm still working on the tests.
```